**Reviewing a teammate's pull request. Does `"version": "latest"` in this Claude Messages API Skill entry choose the newest Claude model?**

```python
{"type": "anthropic", "skill_id": "xlsx", "version": "latest"}
```

No. The model is set by the request's separate `model` parameter. That dictionary is one entry of `container.skills`, the array naming the Agent Skills Claude can use, and all three keys describe the Skill itself. `version: "latest"` selects the most recently published version of the Skill. `skill_id` is the Skill's identifier: `"xlsx"` here is the Excel Skill, and `"pptx"` would be the PowerPoint Skill. `type: "anthropic"` indicates that the Skill is Anthropic-managed. While you're reviewing, confirm that the request enables the code execution tool in `tools`, because Skills require it.